Told to shrink API costs, a contractor on a wedding-planning assistant opens the config and reaches for the model name first. The project has no eval, meaning no test set that scores output quality.

In Claude API cost optimization, model choice comes last because it constrains the application's intelligence ceiling. Levers that lower spend without lowering quality go first: prompt caching, input-token hygiene, loop hygiene, output-token hygiene and batch processing. Effort and budgets follow, and the model comes after them.

One exception exists. A project that has an eval and runs a hillclimb loop (one change at a time against the eval, keep or revert) explores model and effort combinations early, since the eval can detect when a stronger model at lower effort is the cheaper option. Without an eval that case is invisible and a model swap stays the riskiest change, so this contractor starts with caching.